Kwame watches Claude Code hunt through his C project for a function that had been removed. The transcript fills with errors: a search that simply found nothing is flagged as a failed command, and an edit is blocked as if the file was never read, even though its top lines were just viewed.

Claude Code 2.1.144 cut down these spurious tool errors during search. Viewing a file with `head` or `tail` now satisfies the read-before-edit check, the check that a file was read before it is changed. A "no matches" result, which is exit code 1, from `egrep`, `fgrep`, `git grep` or `git diff` is no longer reported as a command failure. On 2.1.144 or later, an empty `git grep` in Kwame's project no longer shows up as an error.